The handler shown by the command below should be `runc` on a Kubernetes cluster where self-hosted Claude Managed Agents sandboxes are set up for the standard container runtime:

```bash
kubectl get runtimeclass runc
```

Run a session before checking, so that a sandbox starts. The handler is one part of the verification. The session's pod should also list `runc` as its runtime class, and it should be running on one of the nodes reserved for sandboxes.